`session_id` is the path segment that names a session in `POST /sessions/{session_id}/messages` on the research-agent hosting server in Anthropic's claude-cookbooks repository. It must match the regular expression below: one letter or digit first, then up to 63 more characters drawn from letters, digits, underscores and hyphens. The server answers an invalid `session_id` with a 400.

```
^[A-Za-z0-9][A-Za-z0-9_-]{0,63}$
```